Ruth handles finance operations for an education company, and she has noticed that the warning emails about spending stopped reaching her. She wonders whether her address was dropped from the recipients.

The Claude Compliance API records changes to those recipients. The activity `platform_spend_limit_alert_emails_updated` means that spend limit alert email addresses and role targets were updated for an organization. A developer on her team can pull these records from the activity feed:

```
GET /v1/compliance/activities?activity_types[]=platform_spend_limit_alert_emails_updated
```

Two arrays of strings hold the result of the change. `alert_emails` is the updated list of alert email addresses, and `alerted_roles` is the updated list of alerted roles. Ruth can look for her address in `alert_emails`, and check the record's `actor`. Both arrays are optional and nullable, so a given record may include neither list, and code that reads them should allow for that.